**What does Claude still see from the messages I retained before a compaction block?**

*An async tool call was running when threshold compaction (beta) fired, so I kept the earlier messages in my Claude API requests. Do they all count as input again?*

Not when the `compaction` block has a summary. In that case, out of all the retained messages before the block, only the running call and its latest result count toward input tokens. Claude continues to receive those two items.

The earlier messages are there so the API can match the call's later `tool_result` blocks to the call. The call accepts those later results as usual whether or not the block holds a summary. The reduced token count, however, is tied to a summary being present.